**Q: One of our scanned catalogs is 620 MB. Will Claude's file upload accept it, and is there a cap on how much we keep stored?**

That file is too large. The Claude Files API accepts at most 500 MB per file, so a 620 MB catalog has to be reduced or split before upload.

Storage has a separate ceiling of 1 TB in total per organization. Files persist until you delete them or until they reach an expiry, which is optional and set at upload. A file uploaded without an expiry stays until someone deletes it, so with large catalogs it is worth tracking your total against the 1 TB limit.